**Q: Are Chat, Claude Cowork, and Claude Code three different AI models? I assumed Claude Code was a separate, more technical model.**

They aren't separate in that sense. In the Idea stage chapter of "The Founder's Playbook: Building an AI-Native Startup," Anthropic says of the three product surfaces: "The three share the same Claude underneath; what changes is the workspace around it." Picking between them is therefore a choice of working environment. The guide describes Chat as conversational with no setup, Claude Cowork as offering folder access, connectors, skills, and scheduled runs, and Claude Code as offering codebase access, diffs, git, and dev environments. A founder matches the surface to the task at hand.